**Q: Does claude-automation-recommender notice tests, CI, ticket trackers, docs?**

It looks for all four. During codebase analysis, the claude-automation-recommender skill in Anthropic's claude-code-setup plugin treats each as a key indicator for Claude Code recommendations. Testing setups such as Jest, pytest or Playwright configs inform testing hooks and subagents. CI/CD, meaning GitHub Actions or CircleCI, points to the GitHub MCP server. References to Linear or Jira point to an issue tracker MCP. Documentation patterns such as OpenAPI, JSDoc or docstrings inform documentation skills. In the skill's terms, hooks are automatic actions on tool events, subagents are specialized reviewers or analyzers that run in parallel, and MCP servers are integrations with external tools.